The Claude Academy course "AI Fluency for pK-12 Train the Trainer" presents its four lessons in this order:

1. "Introduction: From learner to trainer"
2. "How to use the kit"
3. "Deck and facilitator guide"
4. "Learner workbook"

Following that sequence, the lesson before "Deck and facilitator guide" is "How to use the kit", and the lesson after it is "Learner workbook".